Outbound web identity federation is an AWS STS capability that Claude Platform on AWS depends on. The platform's gateway calls `sts:GetWebIdentityToken` on the server side to mint a JWT (JSON Web Token), then forwards that JWT to Anthropic. Every AWS account has the capability disabled by default, so someone must enable it, and doing so once for each account is enough.